A quoting lead notices that a simulated cycle time is ranked at the bottom of the trust scale, even though it came from a real toolpath. She asks what dragged it down.

The answer is where the speeds and feeds came from. In the CAM path of the quote-build skill (Claude for Manufacturing plugin), every operation records a `cutting_data_basis`:

- `plant_library`: the Plant context table or the named Fusion tool library.
- `estimator_entered`: typed by the estimator in this run, and recorded.
- `fusion_default`: Fusion's own library feeds.

The last value demotes the operation to rung 4, first principles, the lowest rung of the hours ladder, labelled "library defaults, not plant data" (rule 7.1). When applying the data, the skill sets the tool first and the feeds last, then reads them back.